To keep its nightly scripts fresh, a meditation app turns up the model's randomness, and it caps reasoning with a fixed number. On Claude Sonnet 5 those requests are refused. Resetting randomness to its default value doesn't help once the app sends this header:

```
anthropic-version: 2026-10-21
```

Claude Sonnet 5 rejects non-default sampling parameters, the settings that control randomness. On API version `2026-10-21` it rejects any value at all, so the parameters must be left out completely.

The reasoning cap has to go as well, because manual `budget_tokens` is removed on Claude Sonnet 5. Adaptive thinking is on by default, and omitting `thinking` runs it. The remaining dial is `effort`, which supports `low`, `medium`, `high`, `xhigh` and `max`. Variety between scripts can be requested in the prompt.